**Q: I keep books for clients on different systems. What exactly does Anthropic's month-end-prep skill pull from each ledger once the month is agreed?**

Step 2 of this small-business plugin skill fetches two things. The first is the target month's Profit & Loss report: revenue, COGS (cost of goods sold), gross margin, operating expenses and net income. The second is the register, which is defined per ledger. In QuickBooks it is the transaction list, meaning every income and expense line. In Xero it is bills, invoices and the bank-transaction queue, and that scope is stated in the close packet. In Zoho Books it is invoices, expenses and purchase orders, and the P&L itself comes from an export because the connector has no report endpoint.